**I run monthly reviews and usually compare each period to the same one last year. Can the Xero plugin for Claude do that, or does it only give a fixed snapshot?**

It can do that. The Xero listing in the Claude marketplace says the plugin surfaces real-time financial summaries with flexible date ranges and year-over-year comparisons. You can pick the period you care about, such as a single month, and set it against the same period a year earlier. The listing also says the summaries come with links back to Xero for deeper analysis, so when a number needs a closer look you can follow the link and continue in Xero itself.